**Lab exercise: authenticating the `ant` CLI 2.0.0 without credential flags**

Version 2.0.0 of `ant`, the command-line tool for the Claude API, is the first release on API version `2026-10-21`. This exercise walks through the ways it accepts a credential.

*Step 1: try the old habit.*

```bash
ant --api-key "$KEY" models list
```

The command stops with `flag provided but not defined`. Both `--api-key` and `--auth-token` are gone in 2.0.0, after printing a deprecation warning from v1.27.0 onward. The reason is exposure: a value on the command line shows up in shell history and in process listings.

*Step 2: move the key into the environment.*

```bash
export ANTHROPIC_API_KEY="$KEY"
ant models list
```

If you hold an authentication token instead of an API key, the matching variable is `ANTHROPIC_AUTH_TOKEN`.

*Step 3: pipe the key from a secret manager.*

```bash
op read op://vault/anthropic/api-key | ant --api-key-stdin models list
```

The token counterpart is `--auth-token-stdin`. Each of these flags reads standard input to the end, which leaves nothing there for a request body. When a command with either flag needs a body, build it from flags. A third replacement for `--api-key` is `ant auth login`.

*Step 4: read the status output.*

```bash
ant auth status
```

Look at how the credentials are named. They appear as `ANTHROPIC_API_KEY` and `ANTHROPIC_AUTH_TOKEN`, where older releases showed `--api-key / ANTHROPIC_API_KEY` and `--auth-token / ANTHROPIC_AUTH_TOKEN`. The shorter names also appear in the prompt that `ant apply` shows on its first run and in the note about multiple authentication sources.